The Claude Console session viewer for Claude Managed Agents (beta), available to Developers and Admins, is built from three parts. Its timeline minimap is a zoomable overview of activity over time; multiagent sessions get one lane per thread, selecting a lane shows that thread, and selecting a mark jumps to its event. Its transcript shows the conversation. Its Inspector is a resizable side panel with five tabs: Session, Events, Tools, Resources, and Threads.